**Q: My playground is about a data pipeline, not a query, so highlighted code seems like the wrong preview. I gather the data-explorer template switches to a diagram for that. True?**

True. For pipeline-style playgrounds, the data-explorer template in the Playground plugin for Claude Code says to render a flow diagram, either horizontal or vertical, using positioned divs with arrow connectors. A playground is a self-contained HTML file with controls, a live preview and a copyable prompt, and this template's formatted output area can hold syntax-highlighted code or a visual diagram. One of the template's example topics is a data transformation pipeline with the stages source → filter → map → aggregate → output.